**Bun's `proxy` and Deno's `client`**

`proxy` (on Bun) and `client` (on Deno) are `fetchOptions` keys of the Anthropic TypeScript SDK that route requests through a proxy, and they take different kinds of value. Bun's key holds the URL directly:

```typescript
const client = new Anthropic({
  fetchOptions: { proxy: "http://localhost:8888" }
});
```

Deno's key holds an HTTP client that was created with the URL. Deno also imports the SDK with an `npm:` specifier:

```typescript
import Anthropic from "npm:@anthropic-ai/sdk";

const httpClient = Deno.createHttpClient({ proxy: { url: "http://localhost:8888" } });
const client = new Anthropic({
  fetchOptions: { client: httpClient }
});
```